**I'm writing a switch statement for whoever performed a Compliance API activity. What are the cases?**

Switch on `actor.type`. The `actor` field of an Activity object in the Compliance API Activity Feed is a discriminated union, meaning that its `type` value decides which sibling fields exist. Seven types are documented:

- `user_actor`
- `api_actor`
- `admin_api_key_actor`
- `unauthenticated_user_actor`
- `anthropic_actor`
- `system_actor`
- `scim_directory_sync_actor`

The field sets really do differ: `user_actor` has `user_id`, `api_actor` has `api_key_id`, and `system_actor` has a nullable `service`. Add a default branch that passes through any `actor.type` you don't recognize.